Subtitle timing for a video-training company is handled by an agent on an inexpensive Claude model. Most clips come out right. The crowded panel discussions often do not, so the job reruns, and sometimes an editor fixes it by hand. The developer's dashboard counts only the first call, so the model looks cheap.

The tasks that a cheaper model fails decide its bill. A failed task is charged for its tokens, then the retry is charged, and then the failure's downstream cost arrives, here the editor's time.

Moving every clip to a frontier model would overpay for the easy ones. Multimodel strategies on Claude Platform bring in a second model so that frontier intelligence goes to the hard tail while the remaining work avoids frontier rates. Anthropic measured the second model in two shapes, an advisor and an orchestrator.